An energy company's admin has been told to agree to the conditions of a safeguards beta before the team launches its internal maintenance-log assistant on Claude Platform on AWS. He can't find where to do so.

The program is Enterprise Frontier Safeguards (EFS). If the Anthropic account team has already given the organization access, no action is needed. Otherwise he follows these steps:

1. Go to the **Programs** page in the Claude Console, at platform.claude.com/settings/programs.
2. Click **Accept terms** on the **Enterprise Frontier Safeguards** card.
3. If that button isn't there, click **Open Verification Portal** on the same page, then click **Accept terms** in the portal.

The Verification Portal can ask him to confirm the program requirements first. Access also depends on Anthropic having a record that the organization doesn't process protected health information.